A coworking space wants members to reserve a meeting room by typing a sentence. The developer has one booking function and needs to know what the first call to Claude should contain. A single-tool request to the Claude Messages API in the Anthropic Python SDK covers it:

```python
import anthropic

client = anthropic.Anthropic()
tools = [{
    "name": "reserve_room",
    "description": "Reserve a meeting room.",
    "input_schema": {
        "type": "object",
        "properties": {"start": {"type": "string", "format": "date-time"}},
        "required": ["start"],
    },
}]
response = client.messages.create(
    model="claude-opus-5-6",
    max_tokens=1024,
    tools=tools,
    tool_choice={"type": "auto", "disable_parallel_tool_use": True},
    messages=[{"role": "user", "content": "Reserve a room March 30, 2026 at 10am."}],
)
```

Five arguments make up the call. `model` and `max_tokens` are set to `claude-opus-5-6` and 1024, `tools` lists the function definition, `tool_choice` uses type `auto` with `disable_parallel_tool_use` set to `True`, and `messages` holds the member's words under the `user` role.